**The retry produced a different complaint**

Carlos, a technical writer, saw Claude Code report `Couldn't read the stored credentials for MCP server "<name>"` for his documentation service. He unlocked his Mac's keychain and tried again. Now the service says it needs authentication.

The new report means something different from the first. The original error said Claude Code couldn't read its credential store, which calls for a retry and no new sign-in. When the MCP server asks for authentication after that retry, Claude Code found no sign-in it can use for that server, so signing in is now the right step.

Carlos signs in interactively, in one of two ways. He can run `/mcp` inside a Claude Code session, or run this in his shell with the server's name:

```bash
claude mcp login <name>
```